**Where each control lives: a map for administrators of Claude Models on Google Cloud (Anthropic managed)**

Claude Models on Google Cloud (Anthropic managed) is the Claude API, run by Anthropic and reached through a Google Cloud project. Its administrative and compliance controls can be sorted by how you reach them.

| Route | What you find there |
|---|---|
| Claude Console | Workspaces, organization and workspace spend limits, the Compliance API setting, HIPAA readiness |
| API calls | Workspaces (through the Admin API), the Usage and Cost Analytics API (beta), the legacy Usage and Cost API, the Rate Limits API, the Activity Feed, the Safety Cases API (beta) |
| A request first | Zero data retention (ZDR), which is available on request; customer-managed encryption keys (CMEK) with Google Cloud KMS keys, which your Anthropic account representative turns on |

User profiles for end-customer attribution are available as well.

Two entries in the API row are narrower than their names suggest. Only the usage endpoint of the legacy Usage and Cost API is offered, and the Rate Limits API is there for reading limits.

Code that calls the API row has an address rule and a role rule to follow. Requests for workspaces, usage, cost, rate limits, the Activity Feed and Safety Cases all go to the base URL without the workspace. The offering has three predefined IAM roles, and `roles/claude.admin` is the single one among them that permits usage, cost and Safety Cases API calls.

CMEK spans two routes. After the account representative has turned it on for the Anthropic organization that setup creates, the work moves to the Claude Console and the CMEK setup for Google Cloud KMS, where you create, add, verify and attach the key.